**A colleague said I may have to "link a project" before the ZDR terms appear. We use Claude through Google Cloud, Google managed. Can I just pick any project?**

Don't choose one on your own. On Claude Models on Google Cloud (Google managed), when the Verification Portal doesn't show the Platform Zero Data Retention terms, you might first need to link a project for **Customer use**. Missing terms are one of the cases where you should ask your Anthropic account team before continuing, and which project to link is the question to bring them.

Also read the guidance titled "Keep ZDR off a Google Cloud project" (ZDR stands for zero data retention). Once the terms show up, remember that accepting them too early can give ZDR to customers who aren't eligible.